Starting an agent on a job, such as summarizing a repository's README, and then steering it as the work progresses is done with events that travel from the application to the agent. In Claude Managed Agents (beta) those events have types matching `user.*`. A different purpose, appending context at the system level, has its own outgoing type, `system.message`. Events also move the other way, from the session to the application.